Content filters in the slack-search skill select Slack messages by what kind they are or what they carry. The skill, from the partner-built Slack plugin in the anthropics/knowledge-work-plugins repository on GitHub, lists five:

- `is:thread` keeps only threaded messages.
- `has:pin` finds pinned messages.
- `has:link` finds messages containing links.
- `has:file` finds messages with file attachments.
- `has::emoji:` finds messages with a specific reaction.